**Q: After upgrading the TypeScript SDK, I can't find `last_error` under `delivery_health` on my telemetry destination. Where did it go?**

It sits one level deeper. Since version 1.22.0 of the Anthropic TypeScript SDK (2026-12-16), which removed the deprecated fields from beta telemetry destinations, three fields are read under `delivery_health.traces` instead of directly under `delivery_health`:

| Old path | New path |
|---|---|
| `delivery_health.last_error` | `delivery_health.traces.last_error` |
| `delivery_health.last_error_at` | `delivery_health.traces.last_error_at` |
| `delivery_health.last_success_at` | `delivery_health.traces.last_success_at` |

Check your delete handling during the same upgrade. The API's response to deleting a telemetry destination has `telemetry_destination_id` instead of `id`, so code that reads `id` from that response needs the new name.